One stray line printed ahead of a JSON object is enough to make a hook's decision disappear in Claude Code, and with exit code 0 the transcript gives no error to point at it. A line such as `Shell ready on arm64` placed before `{"decision": "block", "reason": "Not allowed"}` has this effect. The rule behind it is that Claude Code treats hook output as plain text whenever it begins with something other than `{`. Async hooks are the exception to that rule.